An engineering manager, Helen, is writing a short note for her team about add-ons worth trying in Claude Code. One developer asked whether the code search add-on is a single search box or something broader, and she wants an accurate count for the note.

The Sourcegraph plugin for Claude Code has twelve integrated tools. They span three areas: search, code navigation and analysis. The plugin connects to a user's Sourcegraph instance via MCP, and the capabilities it exposes include semantic search, keyword/regex search, commit and diff history, symbol navigation, reference tracing and Sourcegraph's Deep Search.

Helen's note can therefore say that the plugin offers twelve tools covering more than text lookup. Her developers reach them through plain prompts or through the slash commands `/sourcegraph:sg-search` and `/sourcegraph:sg-file`.